A backend developer edits a shared Grafana dashboard from a script, and her save comes back with HTTP `412`. She needs to know what that status means and what a correct update looks like.

The grafana-api skill reference in Anthropic's claude-tag-plugins repository explains that `POST /api/dashboards/db` both creates and updates dashboards. Its body has this shape:

```
{"dashboard":{...},"folderUid":"...","overwrite":bool,"message":"..."}
```

To update, she puts the existing `uid` and the current `version` inside `dashboard`. Grafana returns `412` on a version conflict, so the `version` she sent is the thing to check. She can read the current one from `.meta` in the response to `GET /api/dashboards/uid/{uid}`. A successful call to `POST /api/dashboards/db` returns `id`, `uid`, `url`, `status` and `version`.